Everything worked on Mei's laptop. After she copied her shared-browsing support page to a staging server reached over plain HTTP, she could no longer get a session going, and she wants a list of network settings to check.

The zoom-cobrowse-sdk skill, from the partner-built Zoom plugin in anthropics/knowledge-work-plugins, lists three network requirements for the Zoom Cobrowse SDK:

- HTTPS is required. HTTP works only on loopback or local development hosts.
- Cross-origin requests to `*.zoom.us` must be allowed.
- CSP (Content Security Policy) headers must allow Zoom domains.

The first item matches Mei's case: her laptop counted as a local development host, while a staging server on HTTP does not. She should serve staging over HTTPS, then confirm the cross-origin and CSP settings. The skill points to its `troubleshooting/cors-csp.md` guide for that configuration.